A person who belongs to two directory groups in Claude for Government does not get a blend of both groups' Config values. Say group A ranks above group B. If A has even one setting set or locked, whether tenant-wide or scoped to the person's organization, A's settings apply and B's are ignored. If A has no such configuration and B does, B's settings apply. The rule at work is group priority: the highest-priority configured group is the only one used.